**More kinds of Amazon Bedrock callers in the PHP SDK**

PHP code that deals with the kind of identity behind an Amazon Bedrock call had two more kinds to recognize after 2026-12-16, the date of version 1.22.0 of the Anthropic PHP SDK. The release extended the caller types for Amazon Bedrock with one type for the root user and another for an IAM user.